**Coming to Go from another language. How do the Managed Agents create methods report failure, and what's the first argument?**

Both `client.Beta.Agents.New` and `client.Beta.Sessions.New` in Anthropic's Go SDK take a context as the first argument, for example `ctx := context.Background()`, followed by a params struct. Each returns two values: the created object and an `err`. Test `err` before you read anything such as `agent.ID` or `session.ID`.

```go
agent, err := client.Beta.Agents.New(ctx, anthropic.BetaAgentNewParams{
    Name:  "Coding Assistant",
    Model: anthropic.BetaManagedAgentsModelConfigParams{ID: "claude-opus-5-6"},
})
if err != nil {
    panic(err)
}
fmt.Println(agent.ID)
```

The check after the agent call matters for the next step, since the session you create afterwards is built from `agent.ID`. Repeat the same `if err != nil` check after `client.Beta.Sessions.New`.